**Q: Writing tests for the failure paths of my Claude bash tool handler. What kinds of failures should I cover, and what might the messages look like?**

Three cases make a good starting set. For the Claude API's bash tool (`bash_20250124`), your application runs each command and replies with a `tool_result` block, and each of these failures goes back with `"is_error": true`:

- A command runs too long: `Error: command did not finish within 30 seconds`
- A command doesn't exist: `bash: nonexistentcommand: command not found`
- Access is refused: `bash: /root/sensitive-file: Permission denied`

In every case the message goes in `content`, and the block is sent inside a `user` message. The missing-command block, for example:

```json
{
  "type": "tool_result",
  "tool_use_id": "toolu_01A09q90qw90lq917835lq9",
  "content": "bash: nonexistentcommand: command not found",
  "is_error": true
}
```